Full, Triage, and View are the three roles with which a Claude Security project can be shared. Beyond this per-project sharing, admins can use RBAC (role-based access control) to decide who can create projects and who can view, triage, or manage all projects. Claude Security, Claude's built-in capability for finding vulnerabilities in codebases, is available in beta for users on Enterprise plans.